**Briefing: why Tines selected Claude**

*Company.* Tines, a Europe-based, medium-sized software company, makes a platform for workflow orchestration and automation. Its users are security and IT teams, who rely on it to build, run and monitor their most important workflows.

*Requirement.* Anthropic's case study reports that Tines needed AI that would make workflows more accessible without compromising the security and reliability that its enterprise customers required.

*Model quality.* Stephen O'Brien, head of the Product team at Tines, gave this assessment: "We love the Claude family of models—they've consistently topped the leaderboards, with particularly impressive capabilities in code authoring and tool use."

*Deciding factor.* What settled the choice was that Claude is available in Amazon Bedrock, which met Tines' strict security requirements. Tines runs on Amazon Web Services (AWS), where Claude is offered. O'Brien named two consequences: Tines can build on AI models without networking over the public Internet, and it can do so without introducing additional subprocessors of its users' data.

*Integration experience.* Looking back on the work, O'Brien said that "Amazon Bedrock made integration straightforward from a technical, security, and infrastructure perspective." He added: "We love that it didn't expand our risk envelope."

*Resulting use.* Tines uses Claude in Amazon Bedrock to make complex automation accessible to users who are not technical, and it does so while maintaining enterprise-grade flexibility and security.